**Added the refusal middleware, and one older endpoint started throwing**

*Python SDK. That endpoint passes `fallbacks` in its request, and it shares our global client. Everything else is fine.*

The shared client is the cause. Client-side fallback (beta, Messages API) is middleware that retries refused requests on the models you list, and any request that sets `fallbacks` raises an error when it goes through a client carrying that middleware. Give the endpoint its own client:

```python
from anthropic import Anthropic, BetaRefusalFallbackMiddleware

retry_client = Anthropic(
    middleware=[BetaRefusalFallbackMiddleware([{"model": "claude-opus-4-8"}])],
)
plain_client = Anthropic()  # no middleware
```

Route every request that includes `fallbacks` through `plain_client`, and keep `retry_client` for calls that leave the parameter out. Because the middleware covers every request its client sends, the split has to happen at the client level.